A landscaper's crew lead sends ordinary carrier texts, not iMessages, and none of them reach the landscaper's Claude Code assistant. She wants to know whether there is a switch and whether flipping it is safe.

The iMessage plugin for Claude Code has one: the environment variable `IMESSAGE_ALLOW_SMS`, which accepts inbound SMS/RCS in addition to iMessage. Its default is `false`, and the reason is security. SMS sender IDs are spoofable. The plugin lets self-chat, messages to yourself, bypass access control, so a forged SMS that appears to come from her own number would otherwise get past the gate.

The plugin's README says "Only enable if you understand the risk." The crew lead's handle also has to be on the allowlist, added with `/imessage:access allow` followed by the phone number.